**Q: My company pays for the claude.ai Team plan, so we should be able to call the Rate Limits API with that, correct?**

That plan won't get you there. The Rate Limits API is one part of the Claude Platform Admin API, and the Admin API isn't available to organizations on the claude.ai Team plan. If your company also has a Claude Console organization, you can use the Admin API with that organization. Signing up for an individual Claude Console account isn't enough by itself, because an individual account can't create an Admin API key. Such an account first has to set up an organization on the Organization settings page in the Claude Console, at `platform.claude.com/settings/organization`.